A freelance developer has a saved login profile for one client, yet his commands seem to run with other credentials. He vaguely remembers exporting a key in his shell for a different project.

The Anthropic CLI (`ant`) tells him what happened. When `ANTHROPIC_API_KEY` or `ANTHROPIC_AUTH_TOKEN` overrides a profile, it prints a note on stderr, the standard error stream. Version 1.43.0, released 2026-10-19, changed that note so that it names three things: the variable, the profile and the fix.

On 1.43.0 or later, he reads the note to learn which of the two variables is responsible and which profile it overrode, then follows the fix that it states. Because the note goes to stderr, a script that discards that stream hides it from him.